To keep its interface from looking frozen, a tax preparation agent on Claude Opus 4.6 is made to announce what it is doing at fixed intervals. The developer added that rule long ago so that users would see activity while forms were being processed. The agent is now migrating to Claude Opus 5.6 on the Messages API.

Forced status messages like these should be replaced with progress updates. The step applies when the starting model is Claude Opus 4.6, Opus 4.5 or Opus 4.1. If the replacement involves editing `system` or `tools`, apply the change in new conversations. Applying it to a conversation that is already running might require dropping the blocks that fail. An app that shows thinking or the text between tool calls should also ask for summaries with `display`.